An owner preparing to ask AI about zoning laws, licensing requirements or tax changes should settle four points first. One is the exact rule, policy or trend in question. Another is the business's situation, including its offerings, location, customers and stake in the topic. A third is the information sought, such as business impact, compliance steps, deadlines, costs or competitive factors. The last is scope, meaning the level of government (local, state or federal) and whether recent changes matter. This preparation for a detailed prompt comes from the policy and legislation tracking exercise in Claude Academy's AI Fluency for Small Businesses course.